**How the Claude Tag API knows which organization to act on**

No call to the beta Claude Tag API states which organization it is for. The target is always the organization that owns the API key, and the key has to belong to the whole Claude Enterprise organization. There is also no way to narrow a call to a Claude Platform workspace, since Claude Tag resources aren't held in such workspaces. For that reason, a request that includes the `anthropic-workspace-id` header has the header ignored.